# Choosing a network path from the Claude apps gateway to an internal collector

The Claude apps gateway forwards Claude Code telemetry to the URLs under `telemetry.forward_to`. How it reaches a collector inside your network depends on three questions.

**Does the in-cluster collector have its own address, or is it a sidecar?** A collector with its own internal address must be exposed over HTTPS, because destination URLs require `https://`. A sidecar can use plain HTTP on the gateway's loopback interface, the only exception to that rule, provided the gateway's environment contains `CLAUDE_GATEWAY_ALLOW_LOOPBACK=1`. Without the variable, the spelling of the URL determines the failure:

| URL | Result without the variable |
| - | - |
| `http://localhost:<port>` | Config validates, then the SSRF (server-side request forgery) guard blocks each export with `ECONNREFUSED_SSRF` |
| `http://127.0.0.1:<port>` | Boot fails |
| `http://[::1]:<port>` | Boot fails |

**Is `HTTPS_PROXY` set?** If so, exports travel through that proxy. For a direct connection, list the collector in `NO_PROXY` by hostname or by a domain with a leading dot, such as `.internal.example.com`, which requires Claude Code v2.1.277 or later on the gateway server. Confirm that the gateway can reach the collector without the proxy. An entry lacking the leading dot covers that exact name and nothing beneath it, and CIDR ranges never match.

**Is the gateway's proxy-only egress mode turned on?** Then `NO_PROXY` is the wrong tool, since a single entry there keeps proxy-only egress off. Allow the collector in the proxy.